**The `read:claude_tag` and `write:claude_tag` scopes**

`read:claude_tag` and `write:claude_tag` are the two scopes that open the Claude Tag API, the beta API with which Claude Enterprise organizations manage Claude Tag in Slack. They are carried by an Enterprise Admin API key, which can hold one of them or both.

| Scope | Grants |
| --- | --- |
| `read:claude_tag` | Every `GET` endpoint |
| `write:claude_tag` | Every `POST` and `DELETE` endpoint |

A key that has only other scopes gets no access to the Claude Tag API.